Updating `budget` on a scheduled deployment in Claude Managed Agents (beta header `managed-agents-2026-04-01`) affects only sessions fired after the update. The deployment's budget is a spending cap copied onto each session when the cron schedule fires. A session that is already running holds on to the cap it was created with. To adjust that session's limit, send an update to the session itself.